Claude prompt caching, a feature of the Claude API, works on prefixes only. A prefix is the run of rendered prompt content from the very start up to a `cache_control` breakpoint. If anything inside that run changes, the cached content that comes after the change is invalidated. An edit near the top therefore reaches much further than an edit near the bottom. Because every other caching rule follows from this one, the code that builds prompts should be designed around it from the start.